**Reusing Claude for Desktop's server list in a Spring AI Java client**

Servers already set up for Claude for Desktop do not have to be described a second time for a Java application. With the Spring AI MCP Client Boot Starter added as the `spring-ai-starter-mcp-client` dependency, auto-configuration can build Model Context Protocol (MCP) clients at startup from `claude_desktop_config.json`. The application needs the file's location, prefixed with `file:`, as the value of `spring.ai.mcp.client.stdio.servers-configuration`:

```properties
spring.ai.mcp.client.stdio.servers-configuration=file:PATH/TO/claude_desktop_config.json
```